Kenji runs the backend for a language-tutoring app and is adding code that records why a cache lookup was missed. He has written branches for three causes and wonders whether his list is finished.

It is half finished. The Claude Messages API represents the cause with `CacheMissReason`, a union, which is a type whose value is one of several alternatives. This union has six member types. The three he has handled are among them:

- `CacheMissModelChanged`
- `CacheMissSystemChanged`
- `CacheMissToolsChanged`

Three more types belong to `CacheMissReason` beyond those. Code that branches only on the model, system and tools cases would leave the other three unhandled, so Kenji needs either a branch for each of the six or a fallback branch that catches the rest.